While testing a research assistant for a newsroom, Sofia cancels a slow job and assumes its output has been thrown away. Leftover messages from the cancelled job are nevertheless waiting the next time her code reads.

In the Python Agent SDK, `ClaudeSDKClient.interrupt()` sends a stop signal, but it does not clear the message buffer. Messages that the interrupted task already produced stay in the stream, and so does its `ResultMessage`, the message at which `receive_response()` stops. They must be drained with `receive_response()` before the response to a new query can be read. A small helper keeps the two steps together:

```python
from claude_agent_sdk import ClaudeSDKClient


async def stop_and_drain(client: ClaudeSDKClient):
    await client.interrupt()
    async for message in client.receive_response():
        pass  # consume through the interrupted task's ResultMessage
```

After `await stop_and_drain(client)` returns, Sofia can call `client.query()` again and read the new answer with a fresh loop. The draining loop should finish naturally, since `break` can cause asyncio cleanup issues.